# How to upgrade the Claude Code GitHub Action from beta to v1

A workflow file that still names `anthropics/claude-code-action@beta` should be updated to v1 of the Claude Code GitHub Action. Four edits to the step cover the main changes.

1. **Change the version.** In the `uses` line, swap `@beta` for `@v1`, so that it reads `uses: anthropics/claude-code-action@v1`.
2. **Delete `mode`.** The action now works out the mode automatically, so this input comes out of the `with:` block.
3. **Rename the prompt input.** Instructions that sat under `direct_prompt` go under `prompt`.
4. **Gather CLI options into `claude_args`.** This input holds Claude Code CLI arguments as one string. Beta options such as `max_turns` and `model` move into it as flags.

One option in step 4 changes its name entirely. No CLI flag is called `custom_instructions`, so that text is passed with `--append-system-prompt`.

| Beta input | v1 replacement |
| - | - |
| `mode` | Removed |
| `direct_prompt` | `prompt` |
| `max_turns` | `--max-turns` in `claude_args` |
| `model` | `--model` in `claude_args` |
| `custom_instructions` | `--append-system-prompt` in `claude_args` |

After the edits, a step with a prompt, a turn limit and a model looks like this, with authentication inputs omitted:

```yaml
- uses: anthropics/claude-code-action@v1
  with:
    prompt: "Summarize the changes in this pull request"
    claude_args: "--max-turns 5 --model claude-sonnet-5"
```

The migration guide in the `anthropics/claude-code-action` repository has the full input mapping and before-and-after examples.